Short-lived gateway tokens place a restriction on session metadata in self-hosted Claude Managed Agents. If your server forwards metadata keys to obtain these tokens, the forwarded keys must be set when the session is created. After that they are fixed. A session update that adds one of the keys, changes it, or removes it returns a `400` error.